`vsql-extension-builder`, a skill in the VillageSQL Skills plugin for Claude, supports two languages for VillageSQL (MySQL) extensions: C++ and Rust. C++ is the default. The plugin's marketplace listing also says that the skill is commonly used to port PostgreSQL extensions to MySQL, a task for which it has a dedicated porting guide.